**ROUGE leans toward recall, not precision**

*I've always treated ROUGE as a precision metric. Is that the right way to read it for contract summaries from Claude?*

That reading is backwards. ROUGE primarily focuses on recall. The score measures how much a summary generated by Claude overlaps with a reference summary, meaning one that an expert created for the same legal document. This makes it useful for evaluating content coverage: whether the material in the expert's version also shows up in Claude's version. You therefore need an expert-created reference for each document you score this way. The precision-oriented option among the candidate metrics for legal summarization is BLEU, which measures the precision of n-gram matches against reference summaries.